**Q: My new Claude API setup is far cheaper and only slightly less accurate. That's a win, right?**

Only if it still clears your quality bar. The Claude Cookbook's "Cost Optimization on the Claude API" (August 9, 2026) doesn't count a cheap but slightly wrong configuration as an optimization when it misses that bar, and it describes this as the failure mode its eval exists to catch.

Its own example makes the point. Haiku subagents feeding a Sonnet decider cut costs roughly 90% below the Opus baseline in the saved run, yet scored 9/10 in both trials by denying a routine auto claim that should have been approved. The guide's bar was 10/10, so it built on Sonnet at medium effort with auto caching instead.